**`${VAR}` and `${file:/path}` in upstream headers**

`${VAR}` and `${file:/path}` are the Claude apps gateway's secret expansion forms, and both work in an upstream's `headers:` map in `gateway.yaml`. The first loads a header value from an environment variable and the second loads it from a file, so the secret isn't written in the config.

```yaml
    headers:
      x-proxy-token: ${PROXY_TOKEN}
```

If a `${VAR}` resolves to an empty value, the gateway won't start. The `headers:` map, which adds fixed headers to requests for one upstream, needs Claude Code v2.1.277 or later on every replica.